"I put our docs repo on the list of things to clone at startup, so @Claude can read it now, right?" A technical writer asked this after a change to her channel's settings for @Claude, the agent that responds when tagged in a connected chat surface.

The answer is no. The list she meant is the default source repos on an agent scope, which controls what is auto-cloned into new sessions. The config-guide skill of the claude-tag-troubleshoot plugin (in Anthropic's claude-tag-plugins repository) states that listing a repo as a default source does not by itself grant access to it. Access comes from a different setting, the repository permissions on an identity profile, and a GitHub repo must be permitted there before it can appear among an agent scope's default sources. The docs repo therefore goes into an identity profile's repository permissions first, and onto the clone list afterward.